Colorists at a film post-production studio should connect to the shot-notes MCP server once and stay connected, with permission to read and write. The server sits behind an MCP tunnel in Claude Enterprise, and the developer plans to use dynamic client registration.

The field for this is **Requested scopes** in **Tunnel OAuth configuration**, the connector setting that holds the OAuth values. It lists the scopes that Claude requests at sign-in, separated by spaces:

```
openid docs:read docs:write offline_access
```

`offline_access` belongs there when the authorization server's metadata lists it, so that members stay connected.

Dynamic client registration adds a limit. Claude registers the scopes that the MCP server's `401` response names or, if it names none, those in `scopes_supported` of its protected-resource document. Every requested scope has to be among them. If the studio needs one that isn't, it should use its own OAuth client.